A platform engineer keeps her team's rubric for risky changes in a wiki page that reviewers forget to open. She wants it in the repository, where approval rules can use it.

In Claude Approvals (public beta, Team and Enterprise plans), the rubric becomes a custom classifier: a question about a pull request that a Claude model answers. She creates a folder under `.claude/classifiers/`, named in lower-case letters, digits, and `_`, and saves `def.yml` in it with the question and the answers to pick from:

```yaml
# .claude/classifiers/change_risk/def.yml
version: 1
description: "How risky is this change to ship?"
model: opus
prompt: |
  Rate how risky this change is to ship.
  high: it touches sign-in, billing or a data migration.
  medium: it changes behavior a user can see.
  low: anything else.
  When two ratings fit, pick the higher.
outputs:
  risk: { type: ordinal, values: [low, medium, high] }
```

The folder gives the classifier its name, so rules in `.claude/approvals.yml` refer to `change_risk` as `repo/change_risk`. The folder belongs on the default branch.